Advice from an advisor, the stronger model that a Claude Managed Agents agent consults during a turn, does not always arrive as readable text. The advisor model's policy can withhold the content, so a handler for `agent.thread_message_received` should not go straight to joining `"text"` blocks. With the Python SDK under the `managed-agents-2026-04-01` beta, where `ev` is that event, the withheld case is checked first:

```python
if any(block.type == "redacted" for block in ev.content):
    advice = "[redacted advice: content withheld by the advisor model's policy]"
else:
    advice = "".join(block.text for block in ev.content if block.type == "text")
```

The block type that marks a withheld delivery is `"redacted"`.